**Searched for Claude while building an Intune app-protection policy. Nothing comes up. Am I missing a license or something?**

The empty search is expected. Claude for Intune, the managed version of Claude for iOS for Enterprise plan organizations, is not yet on Microsoft's list of protected apps, so it can't be found by searching when you create a policy. Add it manually instead. In the **Apps** tab of your iOS/iPadOS app-protection policy, set **Target policy to** to "Selected apps" and click "+ Select custom apps." Type this bundle ID:

```
com.anthropic.claudeforintune
```

Select the entry so that it shows under **Selected Apps**, and only then click "Select." Back on the Apps tab, confirm that the bundle ID is listed under **Custom apps** before you click "Next."